**Q: Once I choose a candidate, the Small Business plugin sets them up in Gusto automatically, doesn't it?**

It does not. The hiring-screener skill in Anthropic's Small Business plugin tells Claude, "Never create a payroll record automatically." Claude is to show the values, get the owner's explicit yes on each one, and only then hand off to the `payroll-prep` skill and Gusto.

The handoff carries six values: legal name, start date, pay rate and basis, classification (employee or contractor, exempt or non-exempt), work location, and pay schedule. The skill's reason for confirming each is that wage, classification and start date carry legal and tax consequences, and a misclassification is expensive to unwind months later.